A bare process started under a user's account can read SSH keys, cloud credentials and the whole home directory. Putting it in a container, sandbox or VM removes that default access, and granting only named directories, read-only when that is enough for the job, narrows what remains. This pairing of isolation and limited filesystem access is the recommended way to run third-party Model Context Protocol (MCP) servers locally. The directory limit is only enforced by the isolation, because nothing in the protocol stops a malicious server from ignoring a configured allowlist.